Routing accuracy and rerouting rate are paired measures for support ticket routing, useful for a Claude-based router and for systems with no LLM. The first is typically the percentage of all tickets that go to the correct team or individual on the first try; industry benchmarks often aim for 90–95 percent, though this can vary with how complex the support structure is. The second counts how often tickets must be reassigned after initial routing. Keep it below 10 percent; top-performing systems get to 5 percent or less.